Under the clinical-trial-protocol skill from Anthropic's anthropics/healthcare repository, the informed consent form (ICF) is signed and dated by two people: the participant, or their legally authorized representative (LAR), and the person obtaining consent. The original stays in the study records, the participant gets a copy, and consent is documented in the medical record. A protocol amendment that adds new risks requires re-consent. The amended ICF is submitted to the institutional review board (IRB), and both currently enrolled and new participants sign the updated form.